# How to run a voice conversation with Claude on the web or in Claude Desktop

Voice mode, a beta feature on all Claude plans, lets you speak to Claude and hear it answer. These steps cover the web and Claude Desktop; the mobile apps have different controls.

## Start talking

1. Log in to your Claude account and open a new chat.
2. Find the sound wave symbol in the lower right corner of the chat window and select it. This activates voice mode.
3. Say your prompt. Your words fill in the chat input automatically as you talk.
4. Finish speaking, and Claude responds to carry the conversation on.

## Change the model mid-conversation

Click the model selector while voice mode is on and pick the model you want. The choice is of a model only. You don't select a specific generation of it.

## End the session

Voice mode does not turn itself off after one reply. Claude stays in it until you click the "Stop" button, which is also in the lower right corner of the chat window.

## Pick a different voice

Several voices are offered the first time you start voice mode, and you can revisit the choice afterward:

1. Go to **Settings > General**.
2. Scroll down to **Voice settings**.
3. Click an option to hear a preview of it. A second click on the same option stops the preview.
4. Select the voice you prefer.